**Q: If I understand correctly, with the Sisense connector I can ask a question, get a chart, and keep adjusting it without starting over each time. Is that right?**

That's right. With Sisense MCP, you put a business question to Claude in plain language, and Sisense builds the query, runs it and returns the numbers. You can then chart the result and refine it in follow-up messages by adding a filter, switching the chart type, or breaking a metric down another way. Each turn builds on the last, so a request to change the chart type applies to the chart you already have.